A developer running a language-tutoring chat app shows an internal gauge of how large each student's conversation has grown. She worries that measuring a long conversation might itself cause older lessons to be summarized, or that the number will ignore summaries already written.

Her app uses threshold compaction, a beta feature of the Claude Messages API (beta header `compact-2026-01-12`) that summarizes older context into a `compaction` block once input tokens reach a set trigger. The measuring tool that fits is the token counting endpoint, `/v1/messages/count_tokens`. It applies any `compaction` blocks already present in the prompt, so the count reflects the conversation after earlier summaries. It never triggers a new compaction. She can send the current message list there to learn the effective token count following previous compactions, and no fresh summary is produced by the check.